Transitions between display modes for an MCP App in Claude on mobile work in both directions. An inline card, the form in which the app sits within the conversation, expands to fullscreen with a smooth transition. Closing fullscreen brings the user back to the conversation at the same scroll position. The app's part is to offer a clear visual affordance for expanding, such as a fullscreen button or tap-to-expand.